**Questions and answers: Claude products outside Legacy ZDR**

Legacy zero data retention (Legacy ZDR) is a Claude API arrangement in which Anthropic stores no prompts or responses at rest after returning a response, except where needed to comply with law or combat misuse. These answers concern what it leaves out.

*Are Claude's apps covered on a paid individual plan?* No. Free, Pro, Max and Ultra are consumer plans and are excluded, whether the customer uses the web app, desktop app, mobile app or Claude Code.

*Are the business plans different?* The product interfaces of Claude Teams and Claude Enterprise are not ZDR-eligible either. Claude Code on Claude Enterprise is the one exception, with a ZDR offering of its own that is separate from Legacy ZDR, restricted to qualified Claude Enterprise accounts, and enabled separately by Anthropic.

*What about Claude for Excel?* It is not currently ZDR-eligible.

*Does Claude Managed Agents qualify?* It does not, since it is stateful and keeps session transcripts until you delete them. In the self-hosted form of Claude Managed Agents, which is the exception, you store the transcripts yourself.

*Can every model be used under Legacy ZDR?* Models designated as Covered Models come with a 30-day data retention requirement, unless your organization qualifies to use them with zero data retention.

*Is a connected third-party tool included?* No. Data processed by outside websites, tools or integrations is not covered, and although some may have comparable offerings, you need to review each service's practices. Flagged content and legal holds are also beyond the arrangement's reach.